Proxy rules and log scrubbers written to match `oat01-` should be updated for Claude Code 2.1.332, and the entire value should be masked, according to the Claude Code changelog. The reason is that a prefix ending in `oat02-` is now possible alongside `oat01-`. The credential affected is the self-hosted runner's `CLAUDE_CODE_OAUTH_TOKEN`.